If a remote MCP server replies with `200` and a `WWW-Authenticate` header, expecting Claude to prompt the user to sign in, no sign-in begins, because Claude's OAuth client disregards that header on a `200` response. To get the OAuth flow started in claude.ai, Claude Desktop, Claude mobile, Claude Code, or Cowork, the server has to answer with HTTP status `401`. Developers who already know MCP authorization should treat this as a Claude-specific requirement.